A Slack member with no linked Claude account opens a direct message with Claude for the first time and gets an introduction that lists suggested public channels to add Claude to. This is expected behavior in a workspace set up for Claude Tag. Account linking is not a condition for receiving it, and members with linked accounts get it too. That introduction is the Claude app's welcome message.